**`memory_store` (Managed Agents on Amazon Bedrock)**

A `memory_store` on Amazon Bedrock is a named container for agent memories in Managed Agents, available through the beta API. It is represented by the `BetaManagedAgentsBedrockMemoryStore` object. Anthropic's example store has the name `"User Preferences"` and the description `"Per-user preferences and project context."`, and its ID, `memstore_01Wf3kQ8tZxB2mVr7HcJ4aNd`, shows the `memstore_` prefix used for these stores.